**Our nightly `claude -p` job used to die with "The response above may be incomplete" the moment the stream hiccupped. Is that still what happens?**

Not since Claude Code v2.1.246. In non-interactive sessions, which include `-p` runs, Agent SDK runs and cloud sessions, Claude Code now handles a cut-off response in the main conversation by continuing the turn from the partial output. This applies when the interrupted response contains text but no tool calls. For such a response, the "The response above may be incomplete" notice shows up only after Claude Code has used up those continuations. Versions before v2.1.246 ended a non-interactive turn with the notice at the very first cut-off, which matches what you remember.